To find out which Zoom classic OAuth scope goes with a given Zoom API, a developer needs a list that pairs each scope with what it permits and the APIs tied to it. The partner-built Zoom plugin for Claude, in the anthropics/knowledge-work-plugins repository on GitHub, carries such a list, drawn from developers.zoom.us/docs/integrations/oauth-scopes/. It sits inside the plugin's `oauth` skill, at the path `skills/oauth/references/classic-scopes.md`.